**Can I reuse the hosted Managed Agents examples against my own server?**

*The hosted Claude Managed Agents guides are full of samples. Do I have to rewrite them all for our self-hosted server?*

Mostly no. SDK and `ant` CLI examples call your self-hosted Claude Managed Agents server when you run them in a terminal where `ANTHROPIC_BASE_URL` and `ANTHROPIC_API_KEY` are set to your server's address and server API key. For the quickstart stack, run this from the directory holding `.env`:

```bash
export ANTHROPIC_BASE_URL=http://127.0.0.1:8400
export ANTHROPIC_API_KEY=$(grep '^CMA_SERVER__API_KEY=' .env | cut -d= -f2)
```

The cURL examples need an edit, since their URLs name `https://api.anthropic.com`. Swap that address for `$ANTHROPIC_BASE_URL` before running one. Certain features also need a server setting first, or a change to the example.